**Writing a terminal client. What marks the boundaries between the parts of a streamed Claude reply, so I can print a header before each part and a blank line after?**

Those parts are called content blocks, and two events bracket each one. `content_block_start` announces that a new block, such as text or `tool_use`, is beginning. `content_block_stop` says that block is complete. With the Claude TypeScript SDK:

```typescript
for await (const event of stream) { // stream from client.messages.stream(...)
  switch (event.type) {
    case "content_block_start":
      console.log(`[${event.content_block.type}]`);
      break;
    case "content_block_stop":
      console.log("\n");
      break;
  }
}
```

The start event names the kind of block in `event.content_block.type`, which gives you the header. The block's content arrives between the two markers as `content_block_delta` events. A finished block isn't a finished reply; `message_stop` is the event for that.